Placed in a web fetch entry of a Claude Messages API `tools` array, `response_inclusion` can leave out fetch results that a completed code execution call in the same response consumed:

```json
{
  "tools": [
    {
      "type": "web_fetch_20260318",
      "name": "web_fetch",
      "response_inclusion": "excluded"
    }
  ]
}
```

The version must be `web_fetch_20260318` or later. Results of direct calls and of paused code execution calls still arrive in full, and token usage is unaffected. Microsoft Foundry deployments hosted on Azure do not offer response inclusion.